A `self_hosted` environment in Claude Managed Agents (beta) splits the work between two sides. On your side, `bash`, file operations and code execute in a container you control, by way of an outbound-polling worker. On Anthropic's side, the agent loop keeps running as before. Tool execution is the only part that moves. The environment is declared with this config:

```ts
config: { type: "self_hosted" }
```